At the end of each term, a university's IT developer runs a cleanup that removes finished Claude projects. He expects the conversations to remain readable afterward, since his transcript exporter uses a different set of endpoints.

In the new projects experience, sessions share the project's fate. When a user deletes a project, the sessions of its conversation and its threads are deleted with it. Deleting such a project through the Compliance API has a matching effect and deletes its remote sessions too.

The remote session endpoints, available to Claude Enterprise organizations, stop returning a session once it is deleted, and the Compliance API can't recover the transcript. His cleanup should run in this order: export the project's session transcripts, confirm they are saved, then delete the project. Since users can delete projects themselves, a recurring export is useful as well.